**Open pull requests left over from observe mode**

A pull request can merge through a GitHub merge queue without satisfying a policy that you've just begun to enforce. This happens when it was opened and evaluated earlier, while Claude Approvals only observed, and is queued before a fresh evaluation. Claude Approvals doesn't evaluate the commits that the queue creates, so the order of steps matters: start enforcing, rerun the **Claude Approvals** check on every open pull request that was only observed, and then queue it.